**What does the Claude API send back after a successful file upload? I'd like to see it before I write the parser.**

A successful call to Upload File (`POST /v1/files`) returns status 200 with a `FileMetadata` object. Here is the example response:

```json
{
  "id": "file_011CNha8iCJcU1wXNR6q4V8w",
  "created_at": "2025-04-15T18:37:24.100435Z",
  "filename": "document.pdf",
  "mime_type": "application/pdf",
  "size_bytes": 102400,
  "type": "file",
  "downloadable": false,
  "expires_at": "2025-05-15T18:37:24.100435Z"
}
```

Eight fields appear in it: `id`, `created_at`, `filename`, `mime_type`, `size_bytes`, `type`, `downloadable` and `expires_at`. In this sample, `type` is the string `"file"`, `downloadable` is the boolean `false`, `size_bytes` is a number, and the two timestamps are strings. The values describe one sample PDF, so expect your own `id`, name, size and times to differ.